Continuing a conversation after Claude uses the tool search tool in the Claude API takes three things in the next request. First, the assistant's content goes back unchanged, with its `server_tool_use` block (Claude's search call) and its `tool_search_tool_result` block (the search results) left in place. Second, a user message carries the `tool_result` for the tool that Claude discovered and called. Third, the request repeats the same `tools` array, meaning the search tool itself and every definition marked `defer_loading: true`.